Pluto, the example company in Claude Academy's Claude Enterprise deployment course, added its drive and wiki connectors read-only for every group. It added the ticket tracker read-write for Engineering, whose workflow files tickets all day, and the risk owner signed off on that write grant. The payments-eng group, which is kept separate from Engineering, stayed read-only and was left off entirely from any connector whose data sits outside its remit.